`CacheReadInputTokens` and `cacheReadInputTokens` are the names that the Go, C#, Java and PHP Claude SDKs give to the count of tokens served from the prompt cache. Go and C# use Pascal case, Java exposes a camel-case method, and PHP has a camel-case property. All correspond to the Claude API field `cache_read_input_tokens`.

```
Go, C#:  resp.Usage.CacheReadInputTokens
Java:    .usage().cacheReadInputTokens()
PHP:     $message->usage->cacheReadInputTokens
```